Hiking guides for a regional trail app are drafted by several helper agents, one per trail. The developer wrote "ask the senior model when a difficulty rating is unclear" into each helper's prompt, but no helper ever gets a second opinion.

The app uses Claude Managed Agents (beta). The helpers are subagents, and the senior model is the advisor, enabled through the `advisor` setting of the `multiagent` block. Consulting the advisor is an ability of the session's primary thread only. Subagents have no way to do it, whatever their prompts say.

The instruction belongs in the main agent's system prompt. That agent reads what each subagent reports, and it can consult the advisor mid-turn, for instance to review work before finishing:

```text
When a subagent reports an unclear difficulty rating, consult the advisor before finalizing the guide.
```

The helpers' prompts then only need to ask them to flag uncertain ratings in their reports.